A customer letting Zoom upload Video SDK recordings to Amazon S3 picks between ease of setup and stronger security. The easier choice is to type in an Access Key ID and Access Secret Key, which Zoom stores in encrypted form; this method is named AWS Access Key. The more secure choice has Zoom work through an IAM role and is named Cross Account Access. These are the two authentication methods of BYOS (Bring Your Own Storage), as the Zoom plugin for Claude describes them.